Purchase approvals at a furniture maker take days. When the assembly-guide rewriting job hits its spending cap, the developer's script sends a stop signal "to freeze it safely" until finance replies, then waits for an acknowledgement that never comes.

The job is a dynamic workflow run in Claude Managed Agents (beta), and the budget has already paused it. A `user.interrupt` during that pause ends no run, and no second `workflow_run.status_idle` follows, since the runs are paused already. The script has nothing to wait for.

Nor is the paused run safely preserved. A pause might not stop the run's lifetime from passing. That lifetime is 24 hours by default; the agent can choose a shorter one, and your code can't set it. A run that stays paused can end with `result.error.type: "timeout_error"`. To keep the work, raise or remove the budget before the lifetime runs out.